Staff at a consulting group log in to their cloud account from inside Claude Desktop. Noor, who schedules software updates, wonders whether terminal users need a second configuration and when their behavior will change.

There is no separate set of fields: Claude Code uses the same fields on the Enterprise Admin Console's **Connection** page as Claude Desktop for in-app sign-in to the cloud provider. It signs developers in from these versions:

- In-app Google sign-in: Claude Code 2.1.340 and later.
- In-app Workforce Identity or Entra ID sign-in: Claude Code 2.1.345 and later, unless the sign-in flow is `broker` and browser sign-in hasn't been allowed.

The order of work matters for Noor's schedule. The administrator should set up the sign-in before developers update to the Claude Code version that has it, and tell developers what changes.